A risk detection check that is in progress on a self-hosted Claude Managed Agents server fails if the server restarts during it. Risk detection is the feature whose daily check looks for high-risk sessions and reports new ones by email. Keep this in mind when configuring the SMTP connection, because edited email settings take effect through a server restart, on Docker Compose and on Kubernetes alike.